**Delete chat: what it removes**

Delete chat, in the Claude Enterprise Compliance API, permanently deletes a claude.ai chat together with its messages and any files attached to those messages. The chat can't be restored, and list responses stop including it. For a chat in the unified Claude experience, where a chat can continue in a session in the cloud, the endpoint also deletes the cloud sessions that were started for that chat. Sessions that those sessions started in turn are not deleted.